**Steps to take when no flagged message read succeeds (404)**

First compare your requests with the limits on message reads, then wait and try again. That is the opening move when the Safety Cases API returns 404 for all of your attempts to read flagged messages. Errors that keep coming after this are a matter for your Anthropic account team. Ask them about two possibilities: message reads may not be turned on for your organization, or Anthropic's approval for your organization to turn off Anthropic Human Review may no longer be in place.